**Building a terminal chatbot in Rust. After Claude answers, is it safe to always push the reply onto the history before the next question?**

Not always. The usual pattern in the Anthropic Rust SDK (beta) is to append Claude's reply and then the next user turn to the same params:

```rust
let params = params
    .add_message(message)
    .add_message(MessageParam::user("And what about Spain?"));
```

Here `message` is what `client.messages().create(...)` returned, and `params` is the `MessageCreateParams` you sent. Three kinds of reply should stay out of the history: an empty one, a refused one, and one that was cut off in a tool call. Check for those before calling `add_message(message)`.